A market-intelligence product writes research reports with Claude Sonnet 5.5. Its founder plans a premium tier on the priciest model, expecting report quality to climb with price.

That gain has to be measured, because a more expensive Claude model doesn't always score higher. Anthropic compared models on the 44 DeepResearch Bench II research tasks scored for every model, at default effort (the setting that trades cost against intelligence) on the Messages API. Claude Opus 5.5 scored 2.4 points above Sonnet 5.5 for 1.5 times the cost per task. Claude Fable 5.2 cost 4.3 times as much as Sonnet 5.5 with no measurable gain. Against Opus 5.5, Fable 5.2 cost 2.9 times as much and scored 1.9 points lower.

Before picking a premium model, the founder should score all three on the product's own report requests and set each score beside its cost per task.